What do the spans sent to an Anthropic telemetry destination hold? The answer comes as one of two strings, `"metadata_only"` or `"content"`, which are the available values of a single setting. In the Anthropic Terraform provider that setting is read through the `anthropic_beta_telemetry_destination` data source, which describes an OpenTelemetry OTLP/HTTP destination, and the attribute is `content_mode` inside the `traces` block.